`actor.user_id`, `actor.email_address`, `actor.ip_address`, `actor.user_agent`, and `created_at` connect Compliance API data to a SIEM, a security information and event management system. All five sit on `Activity` records, the events that the Activity Feed returns. The four `actor` fields describe who acted and from which address and client, and `created_at` supplies the time, so a join on them ties a Claude event to matching SIEM entries.